When a sub-agent calls a custom tool in Anthropic's "Ship Your First Managed Agent" workshop, the call comes in on the session stream and carries a `session_thread_id`. AGENTS.md tells the coding agent to answer it the same way as any other call. Custom tools in this Claude Managed Agents workshop execute on the machine where the workshop is running, inside the function `handle_tool()`.